**Q: I connected my account, yet Claude replies in Slack, "Your Claude account is connected, but it doesn't have access in this organization yet, usually because it needs a seat that includes Claude Code." What now?**

Your seat doesn't qualify for one-to-one DMs with Claude Tag. Qualifying takes a seat that includes Claude Code or, on the Enterprise plan, Cowork access on a **Standard** seat or a usage-based **Chat** seat. Ask the admin who manages your organization's Claude account at claude.ai about your seat assignment. Once they've added the seat, mention Claude again in the DM and it picks the conversation back up. If you need an answer sooner, mention `@Claude` in a channel, which keeps working regardless of seat type.